Video SDK app credentials are used on the server in the Android design that the partner-built Zoom plugin for Claude lays out. The component that uses them is a server-side JWT signer. Working back toward the app, the signer is reached through a Token API, and the Token API is called by the Session ViewModel / Controller. Together these steps form the token path of the Android architecture concept for the Zoom Video SDK, in the Zoom plugin within Anthropic's knowledge-work-plugins repository.